The Zoom Video SDK for Linux is a C++ library, as the `video-sdk/linux` skill in the partner-built Zoom plugin for Claude describes it. The skill says the library is optimized for eight things: headless bots, with Docker/WSL support and no display required; raw data access to YUV420 video and PCM audio; raw data injection through a virtual camera or mic; capturing or injecting screen-share data; cloud recording of sessions to Zoom cloud; live streaming to RTMP endpoints; real-time live transcription; and Qt/GTK integration.